Amara manages developer tooling at a university's research computing office on Claude Enterprise. Her spreadsheet lists teams by friendly names such as "Genomics", and she is unsure what to put in the URL when she clears one team's Claude Code configuration.

The Delete RBAC Group Claude Code Managed Settings endpoint, in the beta Claude Code Managed Settings API, identifies the group by ID. It has a single path parameter, `rbac_group_id`, a string containing the RBAC Group's ID. Those IDs start with the prefix `rbac_group_`, for example `rbac_group_012rppKaSVsmTo6NqRDXQXNF`. Her request path then looks like this:

```
DELETE /v1/organizations/claude_code/managed_settings/rbac_groups/rbac_group_012rppKaSVsmTo6NqRDXQXNF
```

The API is limited to Claude Enterprise organizations, and the call needs the header `anthropic-beta: ce-claude-code-managed-settings-2026-10-06`.